**Halting Claude partway through a Slack task on your own connectors**

Changing your mind after Claude Tag has begun working with your email, calendar or another personal connector from your claude.ai account doesn't mean waiting for it to finish. Open the task's Slack thread and find the message in which Claude announced it would use your connectors. Beneath that message is a control that nobody else in the channel can see, labeled **Stop**; selecting it ends the task.